**When an AI impact assessment may not carry over to another jurisdiction**

Two situations can leave an AI impact assessment inapplicable as written: current or planned deployment outside the regimes it covered, and an open choice-of-law question. The remedy is to re-run the analysis or expand the footprint. The stated reason is that AI legal rules, risk classifications and deployment obligations differ materially between jurisdictions and change quickly. This warning comes from the `aia-generation` skill in the ai-governance-legal plugin of anthropics/claude-for-legal, which takes its regimes from `## Regulatory footprint` in the practice profile.